**If Claude browses the web with the browser use tool, whose browser is it? Anthropic's, I assume?**

It's yours. The browser use tool works with a browser that you, the developer, run. Inside that browser, the tool lets Claude do three kinds of things: navigate webpages, read them and interact with them. A job such as opening a supplier's catalog page, reading the listed prices and working the page's controls fits that description.

Plan for operating the browser as part of your own system when you build on the Claude Messages API. If the target is a desktop computer environment and not a webpage, the feature to look at is the computer use tool, which is a separate tool.